While reviewing a colleague's pull request that has Claude produce slide decks, a senior engineer at a marketing agency wants to confirm that every preview feature the request depends on has been switched on. The Skills cookbook's CLAUDE.md in anthropics/claude-cookbooks lists three required beta headers for requests that use Skills, Claude's packages of instructions, code and resources for tasks like document creation. They are `code-execution-2025-08-25`, `files-api-2025-04-14` and `skills-2025-10-02`. The cookbook passes them per request through the `betas` parameter:

```python
response = client.beta.messages.create(
    betas=["code-execution-2025-08-25", "files-api-2025-04-14", "skills-2025-10-02"],
    ...
)
```

The reviewer checks that all three strings appear with those exact dates. Listing only the Skills header would leave out two of the three that the cookbook calls required.